**Two engineers plan reporting for parallel hill-climbs**

Priya and Tom were running several flows of the claude-api skill's `/claude-api hillclimb` loop, each improving a different part of their app against its own eval. Each flow lived in its own directory under `.claude/hillclimb/`, and the full report viewer, `build-report.mjs`, was on disk.

"I'm tired of opening four reports one by one," Tom said.

Priya pointed him to `build-report.mjs --index .claude/hillclimb/`. "That writes an `index.html` with a link to every child flow's report. It comes with the full viewer."

Tom's next worry was a new runner whose traces he didn't trust. He wanted feedback without producing a whole page. Priya suggested `build-report.mjs <flow> --check`, another full-viewer option, which flags the common trace-format mistakes and skips rendering.

"And the older eval? Its run directory is laid out differently."

"Write an adapter, per `shared/evals/report/SCHEMA.md`," she said. "It's typically a few dozen lines. You assemble `Turn[]` from your raw content blocks, compute `RepResult.perf` from `usage`, declare your metrics and hand it straight to `render()`. That's also a full-viewer feature."

Tom then mentioned that their manager wanted a dashboard, and he proposed overwriting `report.html` with it. Priya objected. Anything beyond what the report shows is built as a separate page next to `report.html` and never replaces it, as the "Pages beyond `report.html`" part of the same schema file lays out. She added that the rule covers a chart or an on-page diff for someone on the lite builder, `build-report-lite.mjs`, too.